# Questions and answers: libraries and files in a Zoom Meeting SDK Linux build

The answers below describe the Meeting SDK Linux reference in the partner-built Zoom plugin (anthropics/knowledge-work-plugins) and its CMakeLists.txt template for the `meetingSDKDemo` executable.

**Where does the template look for the SDK's libraries?**
It registers three link directories under the project folder, in addition to the GLib and GIO library directories:

```cmake
link_directories(${CMAKE_SOURCE_DIR}/lib/zoom_meeting_sdk)
link_directories(${CMAKE_SOURCE_DIR}/lib/zoom_meeting_sdk/qt_libs)
link_directories(${CMAKE_SOURCE_DIR}/lib/zoom_meeting_sdk/qt_libs/Qt/lib)
```

**Which libraries are linked?**
The executable links against the GLib and GIO libraries, then gcc_s and gcc, meetingsdk, glib-2.0, curl and pthread.

**Which system packages does the reference install for curl?**
For curl-based fetching of a JWT token on Ubuntu 22/23, it installs libcurl4-openssl-dev, openssl, ca-certificates and pkg-config. Curl support on CentOS 8/9 comes from openssl-devel and libcurl-devel.

**What creates libmeetingsdk.so.1?**
The template does. It runs `ln -sf libmeetingsdk.so libmeetingsdk.so.1` through `execute_process`, with `lib/zoom_meeting_sdk` as the working directory, which produces a symlink to the SDK library.

**How does config.txt reach bin/?**
A `configure_file` call with the `COPYONLY` option copies it from the project folder to `bin/config.txt`.

**What else is placed in bin/?**
A `file(COPY ...)` command copies the SDK files from `lib/zoom_meeting_sdk/` into `bin/`. That folder is also where the template sets `CMAKE_RUNTIME_OUTPUT_DIRECTORY`.